Students should be able to explore how their descriptions of Product (the thing created), Process (the approach), and Performance (the interaction) evolve through Discernment and iteration, and to document how their shared context with AI develops. An instructor prepares for both, after talking with an AI about moving from the Delegation-Diligence loop to the Description-Discernment loop. In Claude Academy's Teaching AI Fluency course, that preparation is the exercise "Creating Your Loop Scenario".